# Decision guide: does the C# MCP quickstart client fit your project?

The Model Context Protocol (MCP) lets a client use tools that servers provide. The C# quickstart client is a console chatbot, powered by an LLM, that connects to such servers. Four questions show whether it matches what you want to build.

**Can your machine run it?** It calls for .NET 10.0 or higher and works on Windows, macOS or Linux. An Anthropic API key from the Claude Console is also required.

**Do you want to work with Microsoft.Extensions.AI?** The client builds its chat layer on that library. It wraps `AnthropicClient` as an `IChatClient` for the model `claude-haiku-5-5`, with the key read from the application's configuration:

```csharp
using var anthropicClient = new AnthropicClient(new() { ApiKey = builder.Configuration["ANTHROPIC_API_KEY"] })
    .AsIChatClient("claude-haiku-5-5")
    .AsBuilder()
    .UseFunctionInvocation()
    .Build();
```

**Is streamed console output what you need?** Each line that the user enters, held in `query`, goes to Claude together with `options`, the `ChatOptions` object that lists the server's tools. The answer is written to the console as it streams:

```csharp
await foreach (var message in anthropicClient.GetStreamingResponseAsync(query, options))
{
    Console.Write(message);
}
```

**Does an interactive session suit the job?** One run follows a fixed sequence:

1. The client connects to the server that you specify.
2. It lists the tools that are available there.
3. It opens a chat session in which you enter queries and receive Claude's responses.
4. It exits the session when you are done.

If all four answers are yes, the C# client is a direct starting point. Developers who work in another language can follow the Python, TypeScript or Ruby version of the same MCP client tutorial.